**What *limited to billing customers* takes away**

*Limited to billing customers* describes an organization that must charge each model request to a linked user profile, the record that stands for a customer. Anthropic applies the limit to some organizations that pass Claude API access on to their customers. Such an organization can't pay for a request itself, so advice to do that doesn't apply. Anything unable to bill a customer through Linked billing (beta, Claude Platform OAuth) is also off limits, for example Message Batches and Claude Managed Agents.